**Telemetry traces** is a beta setting in Claude for Government that adds traces to the telemetry sent to an agency's collector, so the events of one request can be followed together. It is off by default and applies to all products, with Claude Desktop needing version 1.22209.0 or later. Traces carry message and tool content only for the categories selected in **Telemetry content capture**. The **Tool results** category adds tool output only while traces are on, whereas **Full requests and responses** can carry tool output with traces on or off.